`The block is bound to a different conversation` points to a preserved thinking problem when a Claude API request fails with it. Preserved thinking determines whether a model such as Claude Fable 5.2 can use a thinking block, the reasoning from an earlier turn that your code sent back. Each block is tied to the `system`, `tools` and messages that came before it, so those are the parts to compare between requests. Assistant turns should be sent back exactly as the API returned them.